Score a target's integration complexity before signing the letter of intent (LOI) whenever the company runs bespoke internal systems, and give that score heavy weight. The reasoning behind this instruction is that integration risk quietly kills M&A deals, which the memory sums up by calling it the "silent killer". Both the rule and the phrase come from the Brightline Motion seed memory, a fictitious prior-deal lesson in Deal Desk, the Claude Managed Agents workshop sample in anthropics/cwc-workshops.